**Timeline: medication and follow-up rules across a participant's trial**

Protocols drafted with the clinical-trial-protocol skill, from Anthropic's anthropics/healthcare repository on GitHub, set rules for each stage of participation. The drafts are preliminary and require professional consultation.

**Before enrollment.** If a participant previously took a prohibited drug, the protocol should specify a washout period, a drug-free interval ahead of enrollment.

**During the study.** Prohibited drugs stay off limits. The skill's examples are other investigational agents, chemotherapy (unless specified as a combination), immunosuppressive agents (with stated exceptions for managing immune-related adverse events), and strong CYP450 inhibitors or inducers when drug-drug interactions are expected. Some medications must continue instead: Section 6.6 identifies standard of care that cannot ethically be withheld, along with background therapy when the intervention is added to standard of care.

**When the intervention stops.** An end-of-treatment visit is completed, and the reason is documented in the electronic case report form (eCRF).

**After the last dose.** Adverse event monitoring runs for 30 days, or longer for devices and long-acting agents. Visits go on according to the Schedule of Activities, primary and secondary endpoints are still assessed, and survival status is collected if survival is an endpoint.

**If consent is withdrawn.** Partial withdrawal ends the intervention and keeps follow-up visits, whereas complete withdrawal stops further data collection. Whether earlier data may be used is something the protocol should clarify per the informed consent.

**If the participant dies.** Date and cause are recorded, using a death certificate or medical records if possible, and every death is reported as a serious adverse event (SAE).